**How to answer a sampling entry in an MCP `inputRequests` map**

Under Model Context Protocol (MCP) proposal SEP-2322 (Multi Round-Trip Requests, created 2026-02-03), a server can ask a client for several things at once through a map named `inputRequests`. The proposal is Final and retained as a historical record; the current specification holds the authoritative requirements.

1. **Go through every entry.** One map can mix request types. The proposal's example carries an elicitation request and a sampling request side by side.

2. **Identify the request type.** The TypeScript schema defines `InputRequest` as `CreateMessageRequest | ElicitRequest | ListRootsRequest`, and `InputRequests` as `{ [key: string]: InputRequest }`. A sampling request, which asks the client for a model-generated message, uses the method `sampling/createMessage`.

3. **Read the params.** The example entry `"capital_of_france"` supplies `messages`, `modelPreferences`, `systemPrompt` and `maxTokens`. Its single user message asks "What is the capital of France?" with `maxTokens` set to 100.

4. **Build the result.** `InputResponse` is `CreateMessageResult | ElicitResult | ListRootsResult`, and `InputResponses` is `{ [key: string]: InputResponse }`. A sampling request is answered with a `CreateMessageResult`.

5. **Reuse the server's key.** The server chose the key when it issued the request, and the response goes into `inputResponses` under that same key:

```json5
"inputResponses": {
  "capital_of_france": {
    "role": "assistant",
    "content": {
      "type": "text",
      "text": "The capital of France is Paris."
    },
    "model": "claude-3-sonnet-20240307",
    "stopReason": "endTurn"
  }
}
```

These structures serve the proposal's goal of cheaper server-initiated requests for ephemeral (stateless) tools in horizontally scaled, load-balanced deployments. A server must be able to process each request using only the information in it, with no SSE stream, persistent storage layer or stateful load balancing.